A user connecting Claude to their books sees which company is involved and what access is being given before any of it is granted, because the Taokeh connector's sign-in shows both on a consent screen. The sign-in method is OAuth. The resulting connection is tied to that single company in Taokeh, the Malaysian small-business accounting software.